After asking Claude Code to rename a term across her documentation site, a technical writer sees that many files changed in one go. She would rather look at each change separately, at her own pace, than face them all together.

`replay-theater` is built for this kind of review. It is one of the mods in the anthropics/claude-code-playground repository, where a mod means a Claude Code plugin with a hooks module that can alter behavior and draw its own interface. With `replay-theater`, she steps through the file edits Claude made in the last turn, one diff at a time. Its scope is that most recent turn. To load it for a single session, she clones the repository, moves into `claude-code-playground/claude-code/mods`, and runs:

```bash
claude --plugin-dir ./replay-theater
```

The mod requires Claude Code 2.1.287 or later and is shared as-is.